**Q: One endpoint receives webhooks for several MCP subscriptions. How do I tell them apart? Should I make up an ID for each and send it along?**

The server provides the ID, and the client neither generates nor sends it. In the Model Context Protocol (MCP) Events extension (SEP-3415, created 2026-10-05, status Final), the `events/subscribe` response includes `id`, a server-derived handle such as `sub_a3f1c8e2b0d49f7e`.

That handle is deterministic over `(principal, delivery.url, name, arguments)`, where the principal is the identity used for MCP authorization. It stays stable across refreshes and server restarts.

Every webhook POST carries the same value in the `X-MCP-Subscription-Id` header. Store the `id` when you subscribe, then have your receiver read that header to route each delivery.